A cloud architect at a retailer runs the company's document Q&A on Google's cloud, while a sister division builds on Amazon's. Both teams want chunks enriched with context before indexing, and neither wants to move platforms to get it.

Neither has to. Contextual Retrieval, the method of adding chunk-specific context to improve Retrieval Augmented Generation (RAG) with Claude, can be used with AWS Knowledge Bases or with GCP Vertex AI APIs, according to the Claude Cookbook guide "Enhancing RAG with contextual retrieval" of September 13, 2024. It is not a drop-in change: either platform needs a bit of customization, and the guide suggested contacting Anthropic or the AWS or GCP account team for guidance. At that date, prompt caching, which helps manage the method's cost, was still listed as coming soon to AWS Bedrock and GCP Vertex.